**A stream that closes quietly still needs a reconnect (Managed Agents, Python)**

No exception is needed for Anthropic's Python reference tool loop for Claude Managed Agents (beta) to reconnect: if the event stream simply ends before the turn is done, it waits 1 second and opens another. The same wait follows 5xx, 429, 409 and 408 failures, errors with no status, and in-stream error events, which carry status 200. Any remaining 4xx `APIError` is raised. The loop needs Python 3.11 or later and `anthropic` 2.19.0 or later. Once it finishes, leftover prompts and tool runs in the `asyncio.TaskGroup` are cancelled:

```python
for task in tasks.values():
    task.cancel()
```